**Should I paste image data into the prompt text so graders can see it in the eval report? My app, evaluated with `/claude-api build-eval`, takes photos and generates files.**

Save them as sidecar files instead, meaning separate files on disk, and reference them through the structured `attachments` slot. That reference is what lets the report display images, screenshots and generated files inline.

Where the reference goes depends on the direction of the artifact. A photo that your Claude app receives is an input, so attach it on that case's row in `results.jsonl`. A file that the app produces is an output, so attach it on the relevant turn in the case's transcript, `traces/<id>_rep<k>.json`.